**Q: How do I get just the summary text back from the Claude API, with nothing before or after it? I'm using Python.**

The Claude Cookbook's summarization guide handles both ends with tags. The prompt asks Claude to wrap the entire summary in `<summary></summary>` tags. The request passes `</summary>` as a stop sequence, so the reply ends there and the closing tag is trimmed. Afterward, the code drops everything up to and including the opening tag.

```python
response = client.messages.create(
    model="claude-sonnet-5-5",
    max_tokens=8192,
    messages=[{"role": "user", "content": prompt}],
    stop_sequences=["</summary>"],
)
summary = get_text(response).split("<summary>", 1)[-1].strip()
```

Here `get_text` is the guide's helper for reading the reply's text, and `prompt` must include the instruction to use the tags.